**Large PRs and Small PRs: How Claude Code's Code Review Differs Between Them**

Code Review, the multi-agent reviewer in Claude Code, adjusts its effort to each pull request (PR). Size and complexity affect how deep the review goes and what it costs, and Anthropic's internal results differ sharply by PR size.

**Effort.** Large or complex changes are assigned more agents and receive a deeper read. Trivial changes get a lightweight pass. In Anthropic's testing, the average review took around 20 minutes.

**Findings.** Anthropic ran Code Review internally for months before its March 2026 announcement and reported these results:

| | Large PRs (over 1,000 lines changed) | Small PRs (under 50 lines) |
|---|---|---|
| Share that get findings | 84% | 31% |
| Average issues | 7.5 | 0.5 |

Anthropic also said its engineers largely agree with what the tool surfaces, with less than 1% of findings marked incorrect.

**Cost.** Charges follow token usage. Anthropic gives a general average of $15–25 for a review and says the figure scales with PR size and complexity.

**Compared with the lighter option.** Because it optimizes for depth, Code Review costs more than lighter-weight solutions such as the Claude Code GitHub Action. Anthropic describes Code Review as the more thorough of the two, and the GitHub Action remains open source and available.